`url`, `path` and `error` go into a download entry as plain values, without pre-escaping. For the browser use tool (`browser_toolset_20260801`), the Claude API wraps each of them in double quotes and escapes any double quotes and backslashes inside when it renders the `state_changes` entries of a `browser_state` block. Those three fields and `download_id` are each limited to 4,096 characters and may not contain control characters or Unicode line or paragraph separators. `size_bytes` must be a non-negative integer.